An IT administrator has been asked to approve a new legal helper, and he wants to know what it can touch and how the lawyers will call it up. The answer is in the front matter of the launch-watcher agent, part of the product-legal plugin in Anthropic's claude-for-legal repository:

```yaml
model: sonnet
tools: ["Read", "Write", "mcp__jira__*", "mcp__linear__*", "mcp__*__slack_send_message"]
```

The model setting is `sonnet`. The tool list gives the agent `Read` and `Write`, the Jira and Linear MCP tools that reach the launch tracker, and a Slack send-message tool for posting its digest of upcoming launches. As for starting it, the description names three trigger phrases: "what launches are coming", "what should I know about" and "launch radar". It can also be run on a schedule.